**Q: Is the SDK helper for computer use production-stable, and which languages have it?**

It's in beta, and it exists in two SDKs: Python and TypeScript. Each has a computer toolset class for `computer_toolset_20260801`, the version of the computer use tool that gives Claude screenshot, mouse and keyboard actions through one `tools` entry. The beta label belongs to the SDK class. The tool itself is listed as stable on the Claude API, and a toolset request needs no beta header.

Starting from that class, or from a partner's integration, is the recommended route. You can also handle the tool calls yourself: run each `tool_use` call in your environment, return a `tool_result` block for it, and call the API again.